**Claude Science after the standalone app: what ended and what continued**

Access to the standalone Claude Science desktop app ended on December 16, 2026, and on January 8, 2027 for Enterprise. Claude Science itself continues as a beta feature inside Claude. Members of an organization can use it there once two conditions hold: it is available for their organization, and an admin has turned it on.

The commercial terms stayed the same. Claude Science remains part of the plan, with nothing separate to buy, and each plan accounts for usage as follows:

- On Pro, Max, and Ultra, usage draws on the same limits as the rest of Claude, and usage credits work as they did before.
- On Team, usage also counts toward the same limits as the rest of Claude, and the organization's extra usage settings continue to apply.
- On Enterprise, billing is unchanged and runs under the organization's existing usage and spend settings.

Access through the Life Sciences Verification Program (LSVP) carries over as well. A Team or Enterprise organization that was approved keeps its approval, and on Enterprise, access continues to follow the custom roles that the program is assigned to.

How LSVP applies in a conversation depends on the number of approved use cases that an admin has assigned to the member. A single use case applies in Claude chats. A member with more than one chooses a use case for each chat, and High-risk use cases are included in that count. Members who aren't sure what they have been assigned can ask their admin.